A developer is using Claude Code, with its Bash sandbox on, to build a Ruby tool that summarizes school board minutes. The tool's Claude API calls return a 401 because her `ant auth login` token has expired, and the `anthropic` gem, through at least version 2.22.0, does not renew such sign-ins. She considers telling the agent to run the renewal command, `ant models list`, on its own.

Who runs the command matters here. With the Bash sandbox on, a run started by the agent cannot save the new token, and she may then have to sign in again. The renewal works when she types the command herself at the Claude Code prompt, with a leading exclamation mark:

```
! ant models list
```

If that fails, she signs in again by typing `! ant auth login` at the same prompt.